A finance-software team reuses one long prompt across thousands of calls, so most of its input comes from the cache. Their administrator, Oskar, wants to cap incoming tokens for that workspace and count them the way the company-wide allowance probably does. The Claude API's Set Workspace Rate Limits endpoint, `POST /v1/organizations/workspaces/{workspace_id}/rate_limits/{rate_limit_id}`, offers two input limiter types that differ on cache reads. `input_tokens_per_minute` counts every input token, cache reads included. `input_tokens_per_minute_cache_aware` does not count cache reads.

On current models the organization's input-token limit usually has the cache-aware type, so that type is Oskar's likely match:

```json
{"limits": [{"type": "input_tokens_per_minute_cache_aware", "value": 400000}]}
```

A workspace limit of either type applies alongside the organization's limit, not in place of it.